**Q: I got the `agents` example from claude-quickstarts running, which was fun, but now I'm wondering what comes next. Does it push me toward one particular way of extending it?**

It doesn't. The README of the `agents` project in anthropics/claude-quickstarts says, "We remain deliberately unopinionated - this backbone simply gets you started with fundamentals." It names three directions a developer can take from that foundation. You can add domain-specific tools, you can optimize performance, or you can implement custom response handling. The project is a minimal educational implementation of LLM agents using the Claude API, and the README presents these directions as options for you to build on top of the backbone.